**`skills/get` in the MCP Skills Extension**

`skills/get` is a Model Context Protocol method defined by SEP-2640 (Skills Extension, created 2026-04-23, status Final). It returns the entry for one Agent Skill, a directory of workflow instructions containing at least a `SKILL.md`. Every server that declares the `io.modelcontextprotocol/skills` extension MUST implement it. The `params.uri` value MUST be the URI of the skill's `SKILL.md`:

```json
{
  "jsonrpc": "2.0",
  "id": 5,
  "method": "skills/get",
  "params": {
    "uri": "skill://pdf-processing/SKILL.md"
  }
}
```

SEP-2640 records the design as accepted; the current MCP specification holds the authoritative requirements.